**Splitting by show instead of by episode**

A podcast network produces show notes for its back catalog using many agents. The developer finds that the work was divided episode by episode, and she would prefer one show per worker so that the tone stays consistent. She also has an opinion about what should happen when one worker fails.

With dynamic workflows in Claude Managed Agents (beta), the agent that the session runs writes the workflow, a program that runs many agents and combines their results. You can still guide how a run of that workflow does the work, for example how it splits the work and what it does when an agent fails. She might tell the agent, "Give each show to one agent. If an agent fails, continue with the rest and report what failed." The last part matters because a run whose program handles a failure can still end `completed`.